A home-made startup script for a farmers' market vendor directory runs one command, looks at whether it exited with zero, and prints "Claude credentials OK". The developer chose that command because its name sounded like a check.

The command is `ant auth status`, from Anthropic's `ant` CLI for the Claude API. Its job is to tell a person which credential source won and which profile (a saved login) is in use:

```sh
ant auth status
```

That output helps when several credentials exist on one machine, for example an exported `ANTHROPIC_API_KEY` alongside a profile from `ant auth login`. The command reports status only, though, and its exit code should not be scripted against as a health check. The developer should remove that test from the script and run the command by hand whenever the question is which credential `ant` picked.